**Troubleshooting a custom hillclimb results page**

These entries apply to results pages built in addition to `report.html` during an eval hillclimb with the Claude API skill. In that workflow a session proposes one round of changes after another, and variants are scored on train cases and on held-out test cases.

**Symptom: the proposing session saw a test-case judge explanation while checking the page.**
The build script embedded held-out text. Using a script is correct, because the session proposing changes reads no transcripts directly, but a script is no shield. Anything it writes into the HTML is read when that session opens the page to verify it. Change the script so that test-split transcripts, artifacts and judge explanations appear only as links to their files.

**Symptom: the next change is being justified by something the page shows about a test case.**
This breaks the held-out rule even when no transcript was exposed. The proposing session must not see held-out content, and nothing the page displays about a test case may feed the following change. Drop that reasoning from the proposal.

**Symptom: a variant's cost column reads `$0`.**
Check whether the script filled in zero for a value it could not compute. An unknown cost is printed as "not measured". A zero would claim a measurement that was never obtained.

**Symptom: the chart contains points that match no round, or its points are sorted by score.**
A chart on this page plots only what was tried each round, in order. Remove everything else and restore the round sequence. Deleting the chart is also acceptable, since it is optional.